A skill in Claude Cowork is a reusable playbook that teaches Claude to do a specific kind of work the way the user wants, so a good candidate for one is a process the user repeats. Examples include a report they run, a format they always use, or a checklist they follow. Any recurring process the user is tired of re-explaining also qualifies.